**Q: I figured a calendar-style roadmap with bars and dates would be the clearest thing to share with customers. Is that what the roadmap-update skill in Anthropic's Product Management plugin suggests?**

No. The roadmap-update skill, part of the Product Management plugin in the GitHub repository anthropics/knowledge-work-plugins, calls that format the Timeline / Gantt view and says it is not good for communicating externally, because it creates false precision expectations.

The skill describes the view as calendar-based: items sit on a timeline with start dates, end dates and durations, and the layout shows parallelism, sequencing and the dependencies between items. It recommends the format for execution planning with engineering, for identifying scheduling conflicts and for identifying resource conflicts.